As a hosted product, Claude Managed Agents has Anthropic run the agent loop and provision a sandboxed container for every session, which is one run of the agent. The developer's part is to define the agent and its environment. That makes it a fit for someone who wants an agent without operating the loop. One part can still be taken over: with a `self_hosted` environment, the agent's tools execute on the developer's own worker in place of Anthropic's container.